The marketplace listing for the "NSDAP Archiv - DER SPIEGEL" plugin for Claude states that DER SPIEGEL has made the Nazi Party membership records searchable. It speaks to readers who are looking into their family history and puts three questions to them: whether their grandfather was a member of the Nazi Party, the SS or the Waffen-SS, what that fact tells them, and how they can dig deeper into their family's past.